Priya's colleague told her to save her meeting-prep prompt as a skill, a stored workflow in Claude in Chrome. Priya, an event coordinator, still has the classic side panel of the extension, and she wants to know how saving works in her version.

Claude in Chrome is the extension that lets Claude read, click, type and navigate on web pages. For people who still have its classic side panel, the reusable form of a prompt is a shortcut instead of a skill. After a prompt has run successfully, Priya clicks the shortcut icon below that prompt, and it is saved as a shortcut. Shortcuts can also be scheduled, so she can set her calendar review to run every evening.